Lucía is building her first Zoom feature for a language school's website. She wonders how Zoom knows her application is allowed to join meetings, and whether that proof can be skipped for simple joins.

It cannot be skipped. According to the bot authentication reference in the Zoom plugin (part of Anthropic's knowledge-work-plugins repository), that proof is the JWT signature. JWT stands for JSON Web Token, and the signature authenticates an application to use Zoom's Meeting SDK. The reference's answer on when to use it is "Always": every Meeting SDK join requires one.

The signature is generated server-side from two credentials, the SDK Client ID and the SDK Client Secret. Lucía's backend creates it, and the result goes into the `signature` parameter when the Web SDK calls `ZoomMtg.join()`.